# Decision Guide: Session Stream or Thread Stream?

A multiagent session in Claude Managed Agents (beta) offers two kinds of event stream. The session-level stream is the primary thread, where the coordinator agent runs. Each subagent's thread also has a stream of its own. Pick according to what you need to see.

**To learn that a thread now exists, read the session stream.** It emits `session.thread_created` with `session_thread_id`, `agent_name` and `workflow_run_id`. That last field holds the run's id when the thread belongs to a dynamic workflow run, and is `null` for any other thread.

**To watch the coordinator's text being generated, stay on the session stream.** Its live previews are scoped to the primary thread.

**To watch a subagent's text being generated, open that subagent's thread stream.** Pass the `event_deltas[]` parameter that the session stream also accepts:

```
GET /v1/sessions/{sid}/threads/{tid}/stream?event_deltas%5B%5D=agent.message
```

No parameter on the session stream substitutes for this, because a child's previews are never cross-posted there. Previews cover plain assistant text only.

**To watch three subagents live, open three connections.** Give each connection a separate accumulator, the buffer that joins text deltas together, and leave each read loop when `session.thread_status_idle` arrives.

**To follow messages between threads, note which stream you are reading.** The direction of a message event is relative to the thread that carries it. A task that the coordinator delegates shows as `agent.thread_message_sent` on the primary stream and as `agent.thread_message_received` on the child's stream. A handler that treats `agent.thread_message_received` as "a subagent finished" gives the wrong answer as soon as it is attached to a child stream.